**Q: Headline numbers from Anthropic's Hume AI case study?**

The case study opens with three key impact metrics. First, over 2 million minutes of AI voice conversations had been completed. Second, 36% of users chose Claude, a higher share than any external large language model (LLM) integrated with Hume's speech-language foundation model. Third, prompt caching brought an 80% reduction in costs and a 10% decrease in latency. The minutes figure appears in two forms: the headline says "over 2 million," while the body of the case study describes over 1 million distinct conversations totaling nearly 2 million minutes.